**`.claude/rules/` with a `paths:` filter (Claude Code)**

The `.claude/rules/` directory holds Markdown files of instructions for Claude Code. When a file there has a `paths:` filter in its frontmatter, it loads only while Claude is working in the matching part of the codebase. This makes it the right home for a rule that matters in one area and nowhere else. The file below, `.claude/rules/api.md`, loads for TypeScript files under `src/api/`:

```markdown
---
paths:
  - "src/api/**/*.ts"
---
- Validate request bodies with the zod schemas in src/api/schemas/, don't hand-roll checks
- Every new endpoint needs an entry in openapi.yaml, CI fails without it
```